**Q: Where does my prompt go when I send Claude an image: a caption field on the image, or a second message?**

It goes in the same user message, as its own block. In the Claude API, a user message's `content` can be a list, and the question is a separate `{"type": "text", "text": ...}` entry in that list. Anthropic's Python SDK vision examples place the image block first and the text block after it, for base64 and URL sources alike:

```python
messages = [{
    "role": "user",
    "content": [
        {"type": "image",
         "source": {"type": "url", "url": "https://example.com/image.png"}},
        {"type": "text", "text": "What's in this image?"},
    ],
}]
```

Pass that list as `messages` to `client.messages.create`. Switching to inline base64 data changes only the `source` object, and the text block stays where it is.